# Runbook: routing the output of the daily Security posture check

The daily check compares stored Claude Compliance API attestation activities with the Security posture endpoint and labels each control Match, Expected, or Look into. Route results as follows.

## Hold for one more run

Most Look into verdicts wait. Act only if the next run that reads the organization shows the same thing. Runs that did not read it neither count nor restart the wait.

## Act now

- **A recent `completed` attestation over a failing check.** This Look into has no wait.
- **An attestation that is not in effect.** `attested_at` equals the `created_at` of the newest activity (`attested`, `changed`, or `renewed`), but `state` is `review_due`, `check_passing`, or `setting_changed`. The verdict is Expected, yet each new state needs one action, with no activity to wait for. A return to `in_force` resets the count.

## Send to placeholder handling

A placeholder stands in for what one source lacks. These Look into cases follow the placeholder rules in place of the one-run wait:

- An attestation is present, and the store has nothing for the control or only activities older than `attested_at`.
- `status` is `failed`, `current_value` is `null`, and the newest activity is missing or is not `control_failed`. The store lacks a Failed attestation; act once when `status` leaves `failed`.

## Contact Anthropic support, once

After the wait, two cases go to support:

- An `attested`, `changed`, `renewed`, or `cleared` activity is newer than a present attestation's `attested_at`, with no other activity at almost the same time.
- Times match and `state` is `in_force`, but `status` does not pair with the activity's value.

## Close without action

A newer activity that has a near-simultaneous neighbour is Expected, because such changes can be stored in either order.